`finance-month-end-closer` is one of the skills in the Amazon Selling Partner plugin, which connects Amazon Seller Central to Claude and is currently in beta. According to the plugin's Claude marketplace page, the skill closes and reconciles a seller's completed Amazon month. To do this it retrieves the monthly activity, the settlements overlapping the month, the balances carried across month boundaries and the payout statuses.